A brand director at a cosmetics retailer worries that machine-written copy could embarrass her best-selling products, and she asks how a trial could be kept safe.

Anthropic's Enterprise AI Transformation Guide for Retail says a content generation pilot builds operational confidence in three ways. All content requires approval before going live. Quality can be A/B tested against human baselines, meaning generated copy is compared with human-written copy. Teams can also start with low-stakes categories before touching hero products (flagship items) or brand campaigns, so she could begin with a minor category and leave the best sellers alone.

The guide claims that content teams produce descriptions faster while keeping a consistent brand voice across thousands of SKUs, the individual items in a catalog. It adds that creative resources shift from repetitive catalog work to strategic campaigns, and that time-to-market accelerates for new product launches.